`ListenersManager` is the TypeScript class that takes over once the agent in the email-agent demo (anthropics/claude-agent-sdk-demos) has written a listener file, a script that reacts to an email event. In the Listeners specification, the backend detects the new file through the file watcher, `ListenersManager` loads it, and the listener is registered for its event, such as `email_received`. It is triggered on the next email sync with the event data and a context object. The handler filters the data and calls context methods such as `notify` or `starEmail`, and the frontend receives and displays the notification.